**Won't calls to my internal MCP servers get sent to the forward proxy unless I list them in `NO_PROXY`? Ours also prompts for a username and password. This is a Claude Enterprise MCP tunnel on Docker Compose.**

There's nothing to exclude. In the MCP tunnel stack, only connections to Anthropic use the forward proxy, so you need no `NO_PROXY` variable. Give the tunnel client and the setup component `HTTPS_PROXY` with an address that starts with `http://`, and leave `HTTP_PROXY` unset.

As for the username and password, the preferred approach is a rule on the forward proxy that lets the tunnel stack through without credentials. Ask whoever runs the forward proxy for that rule.